`user_profile_id` is the SDK setting that attributes a Claude API request to an end customer's user profile. When it is set, the SDK or the `ant` CLI adds the `anthropic-user-profile-id` header for you. In this Python example, `profile_id` holds the customer's stored `uprof_` ID:

```python
client = anthropic.Anthropic()

message = client.messages.create(
    model="claude-opus-5-6",
    max_tokens=1024,
    messages=[{"role": "user", "content": "Hello, Claude"}],
    user_profile_id=profile_id,
)
```

The spelling varies: Java uses `.userProfileId()`, PHP uses `userProfileID`, C# and Go use `UserProfileID`, and the CLI uses `--user-profile-id`.